**Do I need to apply for special access before I can run the knowledge-wiki quickstart?**

Normally you don't. The knowledge-wiki quickstart in anthropics/claude-quickstarts runs entirely on Claude Managed Agents, which is in beta and is enabled by default for API organizations. Managed Agents supplies the memory stores, agents, sessions and dynamic workflows the tutorial uses. If `client.beta.agents.create` returns a permission error, ask your organization's admin. On the software side, the notebook needs Python 3.11 or later and the public `anthropic` Python SDK at version 2.0 or later, which `requirements.txt` installs. The SDK sends the beta headers for you.